**`GOOGLE_APPLICATION_CREDENTIALS` and the `vertex` provider**

`GOOGLE_APPLICATION_CREDENTIALS` names a credentials file, one of two forms of Google Application Default Credentials that a self-hosted Claude Managed Agents server uses when `inference.provider` is `vertex`. The other form is the service account that Compute Engine, Cloud Run, or GKE attaches. Either identity needs the `roles/aiplatform.user` role on the Google Cloud project. In that project, enable both the `aiplatform.googleapis.com` API and the Claude models that you use.